An older object version has disappeared for good from a bucket, and the developer of a Claude-based pet-adoption matcher wants to know which of Anthropic's identities could have removed it. The bucket is Amazon S3 customer-owned storage for Enterprise Frontier Safeguards (EFS, in beta), which Anthropic reaches through seven IAM roles.

The object's location narrows the answer, since four roles delete permanently and each has its own area:

- `media-erasure` removes object versions under `media/`.
- `verify` removes test objects and their versions under `verify/`.
- `transcripts` removes Transcript versions under `transcripts/`.
- `review` removes Safety Cases, summaries and Safety Notices.

The `maintenance` role can be ruled out. It adds delete markers under `slab/`, `media/` and `slab-manifest/`, but it never removes an object version.